**I want to stop new sessions on an old environment without deleting it. Possible?**

*Python SDK, Claude Managed Agents.*

Archive it. An archived environment in Claude Managed Agents (beta) becomes read-only and allows no new sessions. Deletion is a separate call. The management methods sit under `client.beta.environments`, where `client` is your SDK client and `environment` is the object returned at creation:

```python
environments = client.beta.environments.list()
env = client.beta.environments.retrieve(environment.id)

# Read-only, no new sessions
client.beta.environments.archive(environment.id)

# Or remove it
client.beta.environments.delete(environment.id)
```

`list()` returns your environments, and `retrieve` fetches a specific one by its ID, which is handy for confirming the target first. An environment persists until you archive or delete it.